The senior attorney who used to receive Daniel's escalations has moved to another team. Daniel, who advises a hardware product group, set up his legal assistant in Claude months ago and does not want to sit through the entire setup again to replace one name.

He uses the Product Legal plugin from the Claude marketplace, and its customize skill handles this case. The skill gives guided customization of the product counsel practice profile. It lets a user change one thing without re-running the whole cold-start interview, which is the setup step where the plugin connects to the launch tracker, reads past reviews and learns the user's risk calibration.

Escalation contacts are among the items that customize can adjust, and so is risk calibration. Daniel can therefore run customize, update the contact, and skip a second full interview.